Mei's team had added a linting plugin to one repository's settings on their laptops and relied on it appearing when they opened the same path on a remote server. After an update it was absent there, while a personal plugin that the repository had switched off was suddenly active.

Both symptoms trace to a breaking change in Claude Desktop v6.28899.2 (2026-11-19): SSH sessions in Code ignore a project's plugin settings on the local computer. Project-scope and local-scope plugins no longer reach the same path on the host. Mei can install the linting plugin on the host or install it at user scope. User-scope plugins that the project turned off now do reach the host, unless managed or user settings stop them, so the unwanted plugin has to be stopped in one of those settings.